**`claude_code.cost.usage` in Claude Code telemetry**

`claude_code.cost.usage` is a metric that Claude Code exports through OpenTelemetry (OTel). It supports three kinds of analysis: following usage trends for teams or individual people, finding high-usage sessions that are worth optimizing, and attributing spend to particular skills, plugins, or subagent types. The attribution relies on the `skill.name`, `plugin.name`, and `agent.name` attributes. Treat the numbers as approximations, because this metric is not official billing data.